Players of an indie game attach screenshots to bug reports, and the studio's triage bot must choose between Claude Haiku 4.5 and Claude Opus 5.6. The developer wants to know what each model receives from common capture sizes.

Claude Haiku 4.5 is on the standard resolution tier, and Claude Opus 5.6 is on the high-resolution tier, which covers Claude 4.7 and later models. Costs are in visual tokens, the 28×28-pixel patches that Claude processes.

| Screenshot | Standard tier | High-resolution tier |
| --- | --- | --- |
| 1920x1080 px | 1456x819 px, 1,560 tokens | not resized, 2,691 tokens |
| 2000x1500 px | 1269x952 px, 1,564 tokens | not resized, 3,888 tokens |
| 3840x2160 px | 1456x819 px, 1,560 tokens | 2576x1449 px, 4,784 tokens |

On the standard tier, 1920x1080 and 3840x2160 captures end up at the same size and cost. On the high-resolution tier, only the 3840x2160 image is downsized.